From the office, a Ruby parking-permit chatbot reaches Claude without trouble; from a newly provisioned server, it cannot connect, and the developer needs the actual reason.

The Anthropic Ruby SDK raises a subclass of `Anthropic::Errors::APIError` in two situations: when it can't connect to the API, and when the API returns a 4xx or 5xx error response. Connection failures appear as `Anthropic::Errors::APIConnectionError`, and timeouts as its subclass `APITimeoutError`. On either one, `cause` holds the underlying exception.

```ruby
anthropic = Anthropic::Client.new

begin
  anthropic.messages.create(
    max_tokens: 1024,
    messages: [{role: "user", content: "Hello, Claude"}],
    model: Anthropic::Model::CLAUDE_OPUS_5_6
  )
rescue Anthropic::Errors::APIConnectionError => e
  puts e.cause
rescue Anthropic::Errors::APIError => e
  puts e.class
end
```

Because `APITimeoutError` inherits from `APIConnectionError`, the first `rescue` covers timeouts too. The second catches the remaining API errors.